`--chrome` and `--no-chrome` turn Chrome integration on or off in the sessions that a Claude Code Remote Control server (`claude remote-control`) creates, so Claude can use Chrome on your machine while you work from another device. They require v2.1.273 or later. With neither flag, the pre-created session and any session you start from claude.ai/code or the Claude app begin with Chrome off, even if you enabled Chrome by default. A session the server starts for a project thread follows your default instead, except in `bypassPermissions` mode.

```bash
claude remote-control --chrome
```